**Handing a Slack channel to another team: how do we get Terraform to let go of it?**

Our platform team declared `#incidents` as a Claude Tag channel resource, and now the support leads will look after it in claude.ai. Claude should keep working there as it does today.

**Answer:** Swap the channel's resource block for a `removed` block, which tells Terraform to stop managing the resource, and set `destroy = false` so the channel stays in Claude Tag:

```hcl
removed {
  from = anthropic_beta_claude_tag_slack_channel.incidents

  lifecycle {
    destroy = false
  }
}
```

Run `terraform apply` to finish. If the channel has `anthropic_beta_claude_tag_bundle_target` resources, give each one the same treatment before applying, since destroying them detaches their Bundles. These resources call the Claude Tag API, which is in beta and open only to Claude Enterprise organizations.